Claude Sonnet 4.5 was retired on the Claude API on November 30, 2026. The retirement covers both `claude-sonnet-4-5-20250929` and `claude-sonnet-4-5`, and every Claude API request to the model now returns an error. Anthropic recommends upgrading to Claude Sonnet 5.5. This date is for the Claude API, so the dates on other platforms need a separate check against the model deprecation schedule.